**Pinning `thinking` and `effort` per route**

`thinking` and top-level `effort` should hold fixed values for each route of a Claude API application that relies on prompt caching. Any change to either one invalidates the messages cache, whatever the model. The effect on the other two tiers is model-specific: where a model renders the thinking configuration ahead of tools and system, the tools and system caches are invalidated too. Varying these settings request by request therefore loses at least the cached conversation each time.